**Q: A demand letter just landed on my desk. In the litigation-legal plugin, is there something to run before opening a whole new matter, and how does it differ from intake?**

Start with `/litigation-legal:demand-received`. In the litigation-legal plugin (anthropics/claude-for-legal), that command triages an inbound demand: it provides an options analysis, cross-checks the demand against your portfolio, and hands off to matter intake if the demand graduates into a matter.

`/litigation-legal:matter-intake` is the command for taking in a new matter. It asks uniform intake questions, writes two files, matter.md and history.md, and appends the matter to the portfolio log. As with all of the plugin's output, what you get is a draft for attorney review.